An ordinary default is all that the maker of a plant-nursery ordering assistant wants. The assistant answers stock questions and suggests substitutes, the company is an Azure customer, and he would rather not study every setup choice before launch.

Claude in Microsoft Foundry recommends the Hosted on Azure option for most workloads. A hosting option determines where inference runs, and this one is an Anthropic-operated service on Azure infrastructure. It supports both deployment types that Foundry offers for Claude: Global Standard and US Data Zone Standard.

One check comes first. Hosted on Azure carries only some Opus, Sonnet, and Haiku models, so he confirms that the model he wants is among them. If it is, he picks Hosted on Azure while configuring the deployment. A model outside that set points him to the other option, Hosted on Anthropic.